Hye-jin is building an admin panel where colleagues tick boxes for the pointer actions a web-browsing agent may be offered. She needs a list of keys to put behind the checkboxes.

Her agent uses the browser toolset of the Claude Messages API, declared in `tools` as `type: "browser_toolset_20260801"`. Its members, the individual parts of the browser tool family, include twelve for her panel: `left_click`, `right_click`, `middle_click`, `double_click`, `triple_click`, `left_click_drag`, `left_mouse_down`, `left_mouse_up`, `mouse_move`, `hover`, `scroll` and `scroll_to`. Each takes overrides under its own key in `configs`, so an unticked box can map to an entry such as this:

```json
{"type": "browser_toolset_20260801", "configs": {"middle_click": {"enabled": false}}}
```

A member whose `enabled` resolves to false is withheld from the schema the model receives, while any member missing from `configs` keeps its defaults.